Test cases for an email-triage tool were merged from three exports, and the developer suspects repeats and cut-off rows. She has been scrolling the file by eye before each run against the Claude API.

Tier 1 of an eval case-set audit replaces the scrolling. The case set is the collection of prompts and expected answers that the eval scores. She writes a short script that loads every case and reports:

- exact- and near-duplicate rate
- label or category balance
- prompt-length and expected-answer-length distributions
- schema validity and missing-field counts
- obviously malformed rows

The script is cheap and exhaustive, and it catches skew, duplicates, truncation and broken rows regardless of set size. A close read of a sample follows as tier 2.